**Do I have to type the full path for `/cd`?**

*I like that `/add-dir` in Claude Code suggests folders for me. Last time I tried `/cd`, it offered nothing and I had to spell the whole directory out by hand. Is it still like that?*

That gap was closed. Claude Code 2.1.206, released on July 9, 2026, added directory path suggestions to the `/cd` command, and they match the way `/add-dir` behaves. If you already know the suggestions from `/add-dir`, `/cd` will feel the same. Should `/cd` still show nothing for you, run `claude --version` and see whether your install predates 2.1.206, since earlier versions didn't include the feature.